**Q: I'm new to paid campaigns at our agency. If we add Abency to Claude, which ad platforms can it look at, and with what tools?**

Two platforms are named in Abency's Claude marketplace listing: Google Ads and Meta Ads. The listing says the plugin lets you analyze both from Claude in natural language, with no dashboard to open. Seven entries in Abency's tool list carry the `ads_` prefix: `ads_ad_groups`, `ads_ads`, `ads_campaigns`, `ads_compare`, `ads_overview`, `ads_search_terms` and `ads_timeseries`. Ad analysis uses the same single connection through which Abency manages all of a marketing agency's brands, alongside social posting, keyword research and Google Search Console queries.